A data analyst finishes a 4 MB report on his laptop with Claude's help, then opens a browser and drags the file into OneDrive himself. He can hand that step to Claude.

From Claude Desktop 19.9903.0 on, the local Microsoft 365 connector lets Claude save a device file of up to 7 MB to SharePoint or OneDrive. Claude passes the file's path to `sharepoint_upload_file` or `sharepoint_update_file`, and Claude Desktop sends the content. Eligible files are those in the session's folders and, in a task, any file the user attached.

Three limits apply. Sending files by path is unavailable in a HIPAA-ready organization on the Enterprise Admin Console. It is also unavailable in Code sessions on an SSH host. A Code session in WSL can send files only with Claude Desktop 20.24353.0 or later.